**Worked Example: Reading the Cost Figures in the Copy.ai Case Study**

Copy.ai is a go-to-market (GTM) AI platform whose software spans content creation, localization, outbound prospecting and deal coaching. Claude powers many of those capabilities. Anthropic's case study on the company expresses cost savings in three ways, and simple arithmetic shows how they relate.

**Step 1: the headline.** The case study reported a 75% reduction in content creation costs. It listed this beside a 4x increase in content output, 40% of content generation powered by Claude, and improved brand voice consistency.

**Step 2: the fraction.** It also said Copy.ai's tools enabled marketing teams to produce four times the output for a quarter of the cost. A quarter is 25%, and 100% minus 25% is 75%, so this matches the headline. The case study linked the efficiency to a decreased need for expensive outsourcing and to lower content production overhead.

**Step 3: the dollar range.** Kyle Coleman, Copy.ai's Chief Marketing Officer, said, "Some of our customers have gone from spending $15,000 to $20,000 a month on content creation with writers, freelancers, and agencies to now spending less than 20% of that."

- 20% of $15,000 is $3,000.
- 20% of $20,000 is $4,000.

By this calculation, a customer that started at $15,000 a month came to spend under $3,000, and one that started at $20,000 came to spend under $4,000. That is a reduction of more than 80%, which exceeds the 75% headline. Coleman's statement covered only some customers.